Switching models changes what cached input costs, and the base price is only part of the reason. Claude Opus 4.8 charges 10% of its base input price, the rate for models that are not listed exceptions. Claude Opus 5.6, Claude Opus 5.5, Claude Sonnet 5.6 and Claude Sonnet 5.5 charge 5%. Claude Fable 5.2, Claude Fable 5.1, Claude Mythos 5.2 and Claude Mythos 5.1 charge 2.5%. These model-specific percentages set the price of a prompt caching read.